# Subagents in Claude Code: the basic model

A subagent in Claude Code is a specialized AI assistant that handles one type of task on behalf of the main conversation. It earns its place when a side task produces bulky material, such as search results, logs, or file contents, that you will never look at again. The subagent reads all of it in its own context and hands back only a summary.

Three things define the environment a subagent works in. It has a context window of its own, it has a custom system prompt and specific tool access, and it is bound by your permission rules. A separate context does not mean separate accounting: a subagent sends its own requests, and those count toward the same usage limits as the main conversation.

Subagents come in two kinds:

- **Built-in subagents** ship with Claude Code and are registered by default in interactive sessions. They are Explore, Plan, general-purpose, and the helpers claude, statusline-setup, claude-code-guide and web-fetch. Claude uses them automatically when appropriate. Each inherits the parent conversation's permission rules, and most have a restricted tool set.
- **Custom subagents** are ones you define, with their own prompts, tool restrictions, permission modes, hooks, and skills. The signal to write one is repetition: you keep spawning the same kind of worker with the same instructions.

Both kinds share one boundary. A subagent works within a single session. Work that spans several sessions calls for running agents in parallel, which Claude Code treats as a separate topic from subagents.